**Does `tool_addition` work for the wait tool the way it does for a custom tool, where the block carries the definition?**

No. In the Claude Messages API, a `tool_addition` block is a mid-conversation tool change, and it can't define the wait tool that async tools use. It can only refer by name to an entry that already exists in the request's `tools`:

```json
{
  "type": "tool_addition",
  "tool": { "type": "tool_reference", "name": "wait" }
}
```

Because the `tool_reference` names the wait tool's entry in `tools`, that entry has to stay in the request. If you plan to withdraw the wait tool with a `tool_removal` block and add it back later in the conversation, leave its declaration in `tools`.